`registeredBy` is the field on a tool's entry that says which plugin registered it, and Claude Code's sec-default mod reads it at `tool.list`. A tool registered by a `user`-tier plugin is left out while the mod's `tool.register` rule would refuse it. An `allowedMcpServers` arriving mid-session thus takes the tool away, and it returns when the list goes. With no policy to read, or if the hook fails, every such tool is left out. Organization plugins and built-ins keep theirs, and a server a person configured is untouched. An organization's own hook that rewrites an entry without `registeredBy`, or refuses the listing, keeps the tool from this rule.